**Direct HTTP API calls to HubSpot from Claude Tag**

An admin who expects to register an MCP server, or to reuse a member's personal claude.ai connector, in order to bring HubSpot into Claude Tag is looking at the wrong kind of integration. Pipeline, deal, and contact data arrives through calls to HubSpot's HTTP API, made with Claude's own credential. The piece that makes those calls is the HubSpot connector, found on the Claude's connectors tab of the Claude Tag settings.